Ingrid handles team budgets at a furniture manufacturer and wants each Claude workspace labeled with its owning department. An engineer proposes label names that start with the vendor's name, so they sort together, and asks her to approve the scheme.

The labels are Workspace tags, which the `anthropic_beta_workspace` data source in the Anthropic Terraform provider (public beta) exposes as `tags`. The attribute is a Map of String: user-defined key-value pairs where both key and value are strings. On the data source it is read-only, so Terraform can look up what a Workspace is tagged with.

The proposed scheme breaks the stated rule for keys, which may not begin with `anthropic`. A key such as `anthropic-department` is not allowed, while `department` follows the rule, so Ingrid asks for the prefix to be dropped.